# How to create and run an Agent Skill in VS Code with GitHub Copilot

An Agent Skill gives an agent instructions for a task through a `SKILL.md` file. These steps build a dice-rolling skill and test it. You need VS Code with GitHub Copilot.

**Write the file.** VS Code looks for skills in `.agents/skills/` by default, so create `.agents/skills/roll-dice/SKILL.md` in your project. The file opens with frontmatter between `---` lines, and the instructions follow in Markdown:

````markdown
---
name: roll-dice
description: Roll dice using a random number generator. Use when asked to roll a die (d6, d20, etc.), roll dice, or generate a random dice roll.
---

To roll a die, use the following command that generates a random number from 1
to the given number of sides:

```bash
echo $((RANDOM % <sides> + 1))
```

```powershell
Get-Random -Minimum 1 -Maximum (<sides> + 1)
```

Replace `<sides>` with the number of sides on the die (e.g., 6 for a standard
die, 20 for a d20).
````

The body offers one command for bash and one for PowerShell. Leave `<sides>` as a placeholder, because the agent fills it in from the user's request.

**Run it.**

1. Open the project in VS Code.
2. Open the Copilot Chat panel.
3. Choose **Agent** mode from the mode dropdown at the bottom of the chat panel.
4. Type `/skills` and confirm that `roll-dice` is in the list. If it is absent, check that the file sits at `.agents/skills/roll-dice/SKILL.md` relative to the project root.
5. Ask: "Roll a d20".

The agent should activate `roll-dice`. It may ask for permission to run a terminal command. Allow it, and the agent runs the command and returns a random number between 1 and 20.